Feature Dev, a plugin offering a 7-phase feature development workflow with three specialized agents, showed 256,017 installs on its Claude marketplace listing. The figure appeared on the page at claude.com/marketplace/plugins/feature-dev, in a field labeled "Installs" next to the install option and a link for viewing the plugin's code.